**Q: Can I sort each person on my team into one of the AI mindsets from Claude Academy and use that as their profile for the year?**

A fixed label per person doesn't fit how the mindsets work. The tutorial "Building AI-fluent organizations" identifies seven mindsets to look for, where a mindset is a belief about what AI can and can't do and its place in someone's work. People often hold several of the seven at once, and they move back and forth between them over time. The set itself isn't final either. Because AI is changing so fast, Claude Academy asks leaders to treat the seven as a working list.